An Enterprise admin who wants Claude to have its own browser across an organization goes to Organization settings → Cowork → Built-in browser. Admins have been able to enable the feature since August 26, 2026, the date on which Anthropic made it available on Enterprise plans. The setting controls Claude Cowork's built-in browser in the Claude desktop app.